Auditability and operational control is a discussion topic of the MCP Financial Services Interest Group (FSIG). It concerns what a financial institution needs to know about a Model Context Protocol (MCP) tool call to review an action or investigate an incident. The group illustrates it with this question: if a connection drops after an order is submitted, what can the client establish about the outcome? The topic is an example, not a predefined deliverable.